**I'm new to embedding Zoom meetings on the web and learn best from working code. Which GitHub repos have samples, and is there one for React?**

Two repositories fit, according to the Zoom Meeting SDK Web skill in the partner-built Zoom plugin of Anthropic's knowledge-work-plugins repository. The first, `zoom/meetingsdk-web-sample`, holds Zoom's official samples for both integration options of the Meeting SDK for Web: Client View, the full-page option with the familiar Zoom UI, and Component View, the embeddable option with a Promise-based API. For React, the skill points to `zoom/meetingsdk-react-sample`, which shows React integration with TypeScript and Vite. Their addresses are https://github.com/zoom/meetingsdk-web-sample and https://github.com/zoom/meetingsdk-react-sample.